# Choosing among UserPromptSubmit, UserPromptExpansion and InstructionsLoaded in Claude Code

Claude Code hooks are handlers that run automatically when a lifecycle event fires. Three events relate to what enters the conversation, and they differ in what a hook can see and decide.

| Goal | Event |
| :- | :- |
| Validate, enrich or reject a submitted prompt | `UserPromptSubmit` |
| Match a skill or custom command by name or arguments | `UserPromptExpansion` |
| Record which instruction files were loaded | `InstructionsLoaded` |

**Choose `UserPromptSubmit` for the prompt as a whole.** It runs on submission, before Claude processes anything, which makes it the place to add context based on the prompt or conversation, check prompts, or block certain types.

**Choose `UserPromptExpansion` for a specific command.** When you type `/deploy staging`, a `UserPromptSubmit` hook is handed that literal line and does not get the expanded skill content. A test on the first characters is unreliable in the VS Code extension, where the `prompt` field can begin with your open file's path or selected text. `UserPromptExpansion` matches on `command_name` and also receives `command_args`.

A block from `UserPromptSubmit` still takes full effect on a command. The command doesn't run, so any shell commands that the skill would inject through `` !`<command>` `` are not executed.

**Choose `InstructionsLoaded` only to observe.** It fires when a `CLAUDE.md` or `.claude/rules/*.md` file enters context, and it is meant for audit logging, compliance tracking or observability. A hook on it has no way to stop or modify the load. Returning JSON fields such as `continue` or `systemMessage` has no effect, because Claude Code discards them.